**Design note: planning a login system around signing in with Claude**

Signing in with Claude is a Beta Service. This note covers standards, fallback login and the **Offline access** setting.

*Standards.* OpenID Connect Core 1.0 governs the flow and the ID token, and OpenID Connect Discovery 1.0 governs the discovery document. Our design allows for two known departures: the default ID token signing algorithm is ES256 where OpenID Connect's is RS256, and the app can't require a new sign-in. We may adopt pushed authorization requests (RFC 9126), but they are optional.

*Fallback login.* We keep a second login method because certain people can't approve any request. That includes someone whose memberships are all in Claude Enterprise organizations, one of which has verified their email domain. `access_denied` on the redirect covers both a refusal and an inability to approve, so our message says only that sign-in didn't complete and presents the alternative.

*Failures without a redirect.* A standard authorization request ends on an error page if a parameter is missing or invalid, or if a scope isn't allowed for the app. We fix the first in code. For the second, we enable the scope on the **Permissions** tab or remove it.

*Offline access.* Turning this setting off on the **Permissions** tab can make refreshes return `invalid_client`, an error that a failed client assertion also produces. Restoring the setting revives refresh tokens that were still valid. If it goes off after a person approves `offline_access`, the code exchange returns `unauthorized_client`. The code isn't consumed, so we restore the setting and resend it before expiry. Other causes of that exchange error go to our Anthropic account team.